**Programmatic tool calling and `tool_reference` blocks rule out async**

Programmatic tool calling lets Claude's code make tool calls, and a call made that way can't be async in the Claude API: it can't get a running result (`"status": "running"`) followed by a late result. `tool_reference` blocks impose a second exclusion. A call whose result contains them can't be async either, because neither a running result nor a late result may hold such blocks. An application sends them once the tool has finished, in one final result that is the call's first result.